Session idle timeout is a setting under Sessions and access on the Config page of Claude for Government. It signs out inactive members. Config works in levels, with each level starting from the one above it, and for this setting lower levels can only shorten the timeout. An organization cannot extend the value that comes from its tenant.